Anthropic's financial services plugins for Claude activate automatically once you add them. The Skills they contain, such as `/comps` or `/dcf`, are applied when they are relevant to the work at hand. You can also invoke a Skill manually during a session, either by typing "/" or by clicking the "+" button.